A developer for an online auction house has a session name, a display name, a password and a token. She wants to know where each goes so that her Windows program can enter the call, and how to tell if the attempt failed at once.

In the Zoom plugin's Windows example for the Zoom Video SDK (Anthropic's knowledge-work-plugins repository), all four values go into a `ZoomVideoSDKSessionContext`. The JWT goes in the `token` field.

```cpp
ZoomVideoSDKSessionContext context;
context.sessionName = g_sessionName.c_str();
context.userName = g_userName.c_str();
context.token = g_jwt.c_str();
context.sessionPassword = g_sessionPassword.c_str();

IZoomVideoSDKSession* session = g_sdk->joinSession(context);
if (!session) {
    std::cerr << "joinSession returned null" << std::endl;
    return false;
}
```

The `g_` strings are `std::wstring` globals loaded from a config file. `joinSession(context)` returns an `IZoomVideoSDKSession*`, and the example treats null as failure. Otherwise it prints "Join session initiated...", and the successful join is reported later by the `onSessionJoin` callback.